`incident-postmortem`, a skill of the claude-tag-oncall plugin for Claude Tag, writes a one-screen summary once an incident is over, for people who weren't there. It covers what happened, impact, timeline, why, fix, follow-ups and one chart, and a person edits and publishes it. The summary is posted and pinned as the incident's final pinned post, with edits made to that one post in place. When write-ups live elsewhere, in the team's doc tool or the person's own copy, only a link is posted and nothing is pinned.